**Passing a base branch to `/code-review ultra`**

`/code-review ultra` accepts a branch name as its argument, which makes ultrareview, Claude Code's research preview cloud review, compare your current branch against that base instead of the default branch.

```text
/code-review ultra develop
```

This example uses `develop` as the base. The base branch doesn't need to exist in your local clone, because Claude Code fetches it from `origin`. If the name has a typo, the error suggests the closest branch name.